**Why a new restriction hasn't reached an older device**

A restriction saved by an administrator won't apply to a device whose Claude Desktop release predates support for it, and the device picks it up once the app has updated. This holds for any setting made in the Enterprise Admin Console, Anthropic's hosted configuration for Claude Desktop 3P. To learn which release introduced a particular key, look it up in the configuration changelog.